**US routing in Go and Java is set on the request, credentials on the client**

For Claude Opus 4.6 on Bedrock (`bedrock-runtime`), the US regional route is chosen by model ID in each message:

```go
message, _ := client.Messages.New(context.Background(), anthropic.MessageNewParams{
	Model:     "us.anthropic.claude-opus-4-6-v1",
	MaxTokens: 256,
	Messages: []anthropic.MessageParam{
		anthropic.NewUserMessage(anthropic.NewTextBlock("Hello, world")),
	},
})
```

Java uses the same ID in `.model(...)`. Pinning the SDK avoids API version `2026-10-21`, which can cause a 400 on models numbered 4.6 or lower. Credentials come from the default AWS provider chain. Go gets it by passing `bedrock.WithLoadDefaultConfig(context.Background())`, from `github.com/anthropics/anthropic-sdk-go/bedrock`, to `anthropic.NewClient`. Java adds `.backend(BedrockBackend.fromEnv())`, from `com.anthropic.bedrock.backends.BedrockBackend`, to `AnthropicOkHttpClient.builder()`.